Turn on and Enable are the controls that activate a skill, a directory of instructions, scripts, and resources that Claude loads for a task, in claude.ai or the Claude desktop app. Your skills list shows one of the two labels, on the skill's row or in its three-dot menu. You can also open the skill and use the switch or the Enable button at the top of its page, whichever it shows. Read the skill's `SKILL.md` and files before using it, because its instructions and scripts run as part of your conversation.